Lucia owns two shops built years apart: a ceramics shop on Shopify and an older print shop on WooCommerce. This week she wants to look at refunds in the first, and in the second she has an order whose status needs changing.

The Windsor.ai for E-commerce plugin for Claude has a separate skill for each store type. The `shopify` skill analyzes and updates a Shopify store through Windsor.ai, covering orders, sales, revenue, average order value, refunds, products, variants, inventory, customers and discounts. Her refund question belongs there. The `woocommerce` skill analyzes and updates a WooCommerce store, covering orders, revenue, products, stock and coupons, and it can update a product or change an order status. That handles her print shop task.